A machine learning researcher at a small startup keeps her training jobs on Modal and is tired of switching between a chat window and a terminal. She wants to know whether Claude can work inside her Modal account instead of only suggesting commands for her to paste.

The answer is the Modal connector, listed in the Claude marketplace on claude.com. The connector lets Claude work with a user's Modal workspace directly. The listing describes Modal as a place to "Train models, build agents, and serve AI applications at scale," which covers the training work she already does there.

To get started, she opens the Modal listing at https://claude.com/marketplace/plugins/modal and uses the "Add to Claude" link, which opens in a new tab.